**Q: If Claude tells me my Xero books have no duplicates, how do I know what it actually looked at? I'm a bit nervous about trusting an all-clear.**

Claude is instructed to tell you. After a duplicate scan of a Xero ledger, the month-end-prep skill in Anthropic's small-business plugin directs Claude to say what was scanned, in words such as "bills and invoices, not bank lines", so that the business owner knows what a clean result covers. The distinction matters because a bill entered twice in Xero creates no bank line until one copy is paid, so a bank-side scan can miss it. The mapping for the Xero scan is in the skill's `xero-reconcile.md` file.